**Decision guide: does a task fit Claude's Filesystem extension?**

Filesystem, found in the Claude plugin marketplace, is an extension through which Claude works with local files. Its listing says it can be useful for tasks such as file management, data processing and automating repetitive work. Four questions, one for each ability that the listing describes, show whether a task matches its 14 tools. The pairing of tools with abilities follows the tool names.

1. **Does Claude need to find its way around folders?** The extension's tools can navigate directories. The names that point to this are `list_directory`, `list_directory_with_sizes`, `directory_tree` and `list_allowed_directories`, along with `search_files` and `get_file_info`.

2. **Must Claude see what is inside a file?** Reading file contents is covered, which matters for data processing. Four tools carry "read" in their names: `read_file`, `read_text_file`, `read_media_file` and `read_multiple_files`.

3. **Will the task produce something new?** Claude can write new files through the extension. The toolset includes `write_file` and `create_directory`.

4. **Do existing files have to change?** Modifying existing files is also among the stated abilities. The toolset has `edit_file`, and it has `move_file` as well, a name that suits file management.

A task that needs one or more of these four abilities on the user's own filesystem falls within what the listing describes. A repetitive job, such as making the same edit in many local files, draws on several of them: navigating, reading and modifying.